`$event->name` on an `agent.tool_use` event holds the name of the tool that the agent is using in a Claude Managed Agents session, as streamed by the PHP SDK (beta namespace). For a `session.error` event, the useful field is the error's message, read as `$event->error?->message ?? 'unknown'`. The `?->` operator keeps the read null-safe, and `??` supplies the fallback string `'unknown'`.

```php
match ($event->type) {
    'agent.tool_use' => print("\n[Using tool: {$event->name}]\n"),
    'session.error' => printf("\n[Error: %s]", $event->error?->message ?? 'unknown'),
    default => null,
};
```